A former teacher, Luis, now leads a four-person homework-help startup. He wants a concrete assignment that would let product work keep its rhythm during a week when he is away.

The Launch stage chapter of Anthropic's Founder's Playbook for building an AI-native startup offers a product management exercise. The founder asks Claude to design a lightweight product management operating system with four parts: a defined sprint cadence, a minimum spec template, a bug triage decision tree, and a weekly metrics brief that pulls from the company's actual data sources.

The founder then sets up Claude Cowork to implement and run the system's recurring operational elements, such as scheduling, routing and report compilation, so they happen on schedule without the founder. In this exercise Claude designs and Claude Cowork operates, because the playbook says Launch stage processes should function without founder intervention.